Switching automatic sync on or off for a GitHub-backed plugin marketplace in a Claude Team or Enterprise organization takes admin-level rights on that GitHub repository. What gets checked is the personal GitHub connection of the person changing the setting, not the Claude GitHub App installation. A person lacking those rights can therefore have a properly installed App and working manual updates, and still see this error on the page: "Cannot access repository. Ensure the repository exists and the Claude GitHub App is installed."